If the server can't switch models after Claude refuses a request, the switch can happen inside the PHP process. The Anthropic PHP SDK includes a component for providers lacking server-side refusal fallback: it retries `->beta->messages` calls on the developer's behalf, doing on the client what the beta `fallbacks` parameter does on the server. Its name is `RefusalFallbackMiddleware`, and it lives in `Anthropic\Lib\Middleware`. It doesn't cover Amazon Bedrock's `MantleClient` or Microsoft Foundry's `Foundry\Client`, where retrying after a refusal is the application's job.